A wedding seating planner written in Go decodes each Claude API reply twice. The Anthropic Go SDK parses it once, and then the developer's own code unpacks the same bytes into a loose map, all to reach one property that has no matching field on the typed struct.

The second pass can go. Response structs in the Anthropic Go SDK keep properties they don't define in a map named `JSON.ExtraFields`. Index that map with the property's name and call `Raw()` on the entry to get its raw JSON as a string:

```go
message, err := client.Messages.New(context.TODO(), anthropic.MessageNewParams{
	MaxTokens: 1024,
	Messages: []anthropic.MessageParam{
		anthropic.NewUserMessage(anthropic.NewTextBlock("Suggest a table layout for 80 guests.")),
	},
	Model: anthropic.ModelClaudeOpus5_6,
})
if err != nil {
	panic(err)
}
raw := message.JSON.ExtraFields["my_field"].Raw()
```

Here `message` is the response struct that `client.Messages.New()` returns, and `"my_field"` is a placeholder for the name of the undocumented property.